Teacher Amaru usually has a dozen windows open at once: lesson plans, a family chat, a half-written letter. He is about to ask Claude to reorganize slides in a presentation app and wonders how much of that clutter Claude will notice.

The task would run through computer use, the beta feature in Claude Cowork and Claude Code on Claude Desktop for Pro, Max, and Ultra plans. To understand how to navigate, Claude takes screenshots of the computer. It can therefore see any information visible on the screen or in the apps Amaru has permitted, including personal data, sensitive documents, and private information belonging to him or to other people. Before starting, he should close files and apps that hold sensitive information, and he should stay mindful of what is visible while Claude works, especially in apps containing confidential material.